Two secrets change in the same week at a bike-share company: the Slack login that its maintenance agent uses and the GitHub token for the repository mounted in its session. The developer's first idea is to tear everything down and build it again.

Claude Managed Agents has an update call for each secret, both under the Ruby SDK's `client.beta` namespace. The Slack tokens live in a credential inside a vault, which holds credentials for MCP servers, and `vaults.credentials.update` replaces them. The GitHub token belongs to a repository resource on the session, and `sessions.resources.update` replaces it.

```ruby
client.beta.vaults.credentials.update(
  credential.id,
  vault_id: vault.id,
  auth: {
    type: "mcp_oauth",
    access_token: "xoxp-new-...",
    expires_at: "2026-05-15T00:00:00Z",
    refresh: {refresh_token: "xoxe-1-new-..."}
  }
)

client.beta.sessions.resources.update(
  repo_resource_id,
  session_id: session.id,
  authorization_token: "ghp_your_new_github_token"
)
```

Here `repo_resource_id` is the repository's ID, taken from `client.beta.sessions.resources.list(session.id)`.